# Review briefing: permissions, pixels and teardown in Zoom share capture

These notes are for anyone reviewing code modeled on the Windows Meeting SDK screen share example in the partner-built Zoom plugin from anthropics/knowledge-work-plugins.

**Access.** Two requirements govern raw share data. `StartRawRecording()` has to be called ahead of the subscription, and the app needs recording permission, which it holds by being host, being co-host, or having been granted it. The example tests permission with `CanStartRecording(false, 0)` on the `IMeetingRecordingController`. When the answer is not `SDKERR_SUCCESS`, it asks through `RequestLocalRecordingPrivilege()` and reports false.

**Frame layout.** Each `YUVRawDataI420` object holds a YUV420 (I420) frame made of Y, U and V planes, sized by `GetStreamWidth()` and `GetStreamHeight()`. For OpenCV, the example allocates one buffer:

```cpp
cv::Mat yuvFrame(height + height/2, width, CV_8UC1);
```

The copies go in a fixed order: width × height bytes from `GetYBuffer()`, then (width/2) × (height/2) bytes from `GetUBuffer()`, then the same amount from `GetVBuffer()`.

**Conversion.** The assembled frame becomes BGR and is saved as an image:

```cpp
cv::Mat bgrFrame;
cv::cvtColor(yuvFrame, bgrFrame, cv::COLOR_YUV2BGR_I420);
cv::imwrite(filename, bgrFrame);
```

**Teardown.** The `cleanup()` function begins with `stopShareCapture()`, which unsubscribes. It treats its three global objects differently. The renderer delegate (`g_shareDelegate`, which receives frames) and the share event listener (`g_shareEventListener`) are each deleted and set to `nullptr`. The renderer pointer `g_shareRenderer` is set to `nullptr` with no `delete`, under the comment "Renderer will be destroyed when unsubscribed".